An office manager named Ingrid has a stack of staff survey responses to analyze and several prompt drafts to compare. So far she has used chained prompts, meaning prompts run one after another in sequence, and the work is slow. Claude for Sheets suits her task. According to an evaluation answer in the Claude Cookbook guide "Retrieval augmented generation" (July 2, 2024), which reflected the documentation of that time, Claude for Sheets had two advantages over chained prompts. It could test prompts in parallel across evaluation suites, which was more efficient than running a sequential chain. It was also better suited to office tasks such as survey analysis and data processing. Ingrid would use it both to try her drafts in parallel and to work through the survey data.